# Runbook: the reminder flag in a Claude API tool-loop harness

This harness repeats a short instruction to Claude after tool calls. A configuration flag picks one of two delivery paths, shown here in Python:

```python
if use_clear_at_beta:
    messages.append({"role": "user", "content": tool_result_blocks})
    messages.append({"role": "system", "content": REMINDER, "clear_at": "next_user_message"})
else:
    messages.append({"role": "user", "content": tool_result_blocks + [{"type": "text", "text": REMINDER}]})
```

## Turning the flag on

Enable the beta `mid-conversation-system-clear-at-2026-08-21`, and confirm that the model and platform support mid-conversation system messages, since availability is the same (Claude Sonnet 5 has no support). Do not confuse it with `mid-conversation-output-config-2026-07-01`, the separate beta for changing effort through `output_config` on a system message. With the flag on, each reminder renders for one turn. Afterward it is cleared: it adds no input tokens, yet it still counts as part of the prefix. On Claude Opus 5.6, open the reminder with a line that names its source, such as "This app received the following while you were working," because that model might otherwise ignore a system message that follows tool results.

## Turning the flag off

The reminder becomes a `text` block, positioned after the `tool_result` blocks within that same user message.

## Rules for both paths

1. Old reminders stay in `messages`. Dropping one on the next request is a history edit, and the prompt cache misses from there on.
2. Such an edit also invalidates all later thinking blocks on Claude Haiku 5.5, Claude Sonnet 5.5, Claude Sonnet 5.6, Claude Opus 5.5, Claude Opus 5.6, Claude Mythos 5.1, Claude Mythos 5.2, Claude Fable 5.1 and Claude Fable 5.2.
3. On Claude Sonnet 5.5, neither path should fire after every tool result, because that model can ignore the reminders.